**Network engineer here. The platform team forwarded me `HTTP 403 Forbidden` from the tunnel client of a Claude Enterprise MCP tunnel and says it's on my side. What would I even look at?**

Go through each restriction that your organization uses, because issuing a new token won't clear this error.

* **IP allowlist:** If an egress address is missing from it, an Owner has to add that address.
* **WebSocket upgrades:** If traffic leaves through a forward proxy, the proxy must allow them.
* **Tenant Restrictions:** If the forward proxy applies a Tenant Restrictions list, that list needs to include the organization that the tunnel belongs to.

The two forward proxy items are likely yours, while the allowlist change needs an Owner or Primary Owner.